An apparent difference between shifts may be nothing more than bookkeeping. This happens when a shift running past midnight is assigned to the wrong production day, which moves night-shift events and inverts clustering by shift with no warning. Each plant has its own rule for the single day such a shift belongs to, and the `onboarding` skill records it. The warning appears in the time-alignment reference of the `root-cause-capa` skill in Claude for Manufacturing.